Kourosh Fraser founded a small property-management startup and built its Zoom Cobrowse feature himself. Testers report that reloading the page ends the session. Separately, everything that ran fine on his laptop fails on the live site.

Both symptoms have an entry in the fast decision tree of the Cobrowse runbook, part of the partner-built Zoom plugin in the anthropics/knowledge-work-plugins repository.

If the **session drops on refresh**, the tree says to check the reconnection window and the browser's privacy and cookie settings.

If the integration **works locally but fails in production**, it lists HTTPS, CSP/CORS and reverse proxy pathing as the things to check. The runbook exempts loopback and local development from its HTTPS requirement, and CSP/CORS must allow Zoom domains, so Kourosh should verify both on the live site along with his proxy's paths.